Answer first is the reporting rule at both levels of the team in the Claude Cookbook's Python multi-agent latency notebook. Helpers reply with their answer followed by the key evidence, as `HELPER_SYSTEM` instructs. The lead puts the answer on line one of a brief final reply. Before that, it splits the task, hands independent pieces to as many as `MAX_HELPERS` helpers via `create_subagents`, gathers results through `wait_for_message`, and steers helpers with `send_message`. Those lead instructions are the `LEAD_SYSTEM` prompt.